# Decision guide: cloud or your own compute in Claude Science

Claude Science, which is turned on inside Claude, analyzes data by having Claude write and run code in a chat. That code can run in two kinds of places.

**Stay with the cloud** if attaching your files to the chat suits the job. The cloud is the default. You attach the files Claude should use, and Claude sends back the figures, tables, and other files it produces.

**Choose your own compute** if the code should run on your computer, or on a server, lab machine, or cluster that you connect. With a connected server, lab machine, or cluster, code can use files where they already sit.

## What gets stored in each case

Attached files and the files Claude makes are kept on Anthropic's servers together with the chat. Anthropic encrypts them in transit and at rest, and other members don't see them unless you share them.

Connecting a machine does not keep everything out of the chat. The chat still saves:

- whatever Claude reads or copies from that machine,
- what the code prints,
- figures and previews of new files.

## What stays the same

Checking results matters in either location, because Claude can make mistakes. You can ask Claude how a number or figure was made. Once code has run, the Reviewer in the chat's activity panel checks Claude's claims and figures against the code and its output. Check any result yourself before you rely on it.